**Which ID goes in the reply?**

A school district's bus-routing app answers an agent's requests for stop locations. The developer can't tell which identifier to send back, and collects the requests until the session goes quiet.

In Claude Managed Agents (beta), calls from the threads of a workflow run (an agent-written program running many agents) arrive on the primary stream, with `session_thread_id` naming the thread. The reply carries the event's `id`, passed as `custom_tool_use_id` (`customToolUseId` in Java, `customToolUseID` in PHP, `CustomToolUseID` in C# and Go) or `tool_use_id` (`toolUseId`, `toolUseID`, `ToolUseID` in the same languages). This Python SDK code answers an allowed call, where `call_tool` is the app's own function:

```python
if event.type == "agent.custom_tool_use" and event.evaluated_permission == "allow":
    result = call_tool(event.name, event.input)
    client.beta.sessions.events.send(
        session_id,
        events=[{
            "type": "user.custom_tool_result",
            "custom_tool_use_id": event.id,
            "content": [{"type": "text", "text": result}],
        }],
    )
```

Answer on arrival, without waiting for `session.status_idle`. The session can stay `running` while other threads work.